**Go SDK: delete one RBAC group's Claude Code managed settings. Which call, and what comes back?**

Use `Delete` on the beta service `client.Beta.Organization.ClaudeCode.ManagedSettings.RBACGroups` in the Anthropic Go SDK. Its arguments are a context, the string ID of the RBAC (role-based access control) group, and a `body` of type `anthropic.BetaOrganizationClaudeCodeManagedSettingRBACGroupDeleteParams`.

```go
var body anthropic.BetaOrganizationClaudeCodeManagedSettingRBACGroupDeleteParams
deleted, err := client.Beta.Organization.ClaudeCode.ManagedSettings.RBACGroups.Delete(ctx, rbacGroupID, body)
```

The request is DELETE /v1/organizations/claude_code/managed_settings/rbac_groups/{rbac_group_id}. You get back an `*anthropic.BetaDeletedClaudeCodeRBACGroupManagedSettings` and an `error`. That result has its own type, separate from the `*anthropic.BetaClaudeCodeRBACGroupManagedSettings` that `Get` and `Set` return for the same path.